Every hour, the Azure Marketplace receives from Anthropic a quantity that stands for a customer's Claude usage. The number is derived from tokens priced in USD at the standard Claude model pricing rates per model and per feature, reduced by any negotiated discount, then expressed in Claude Consumption Units (CCUs) worth $0.01 USD each; $12 of fees, for example, is 1,200 CCU. On the Azure bill it all lands in one CCU line item. This is the billing mechanism of Claude in Microsoft Foundry.